One designer-turned-coder at a furniture marketplace insists she ran more Claude Code sessions on Monday than the company's summary sheet shows. The sheet's script stores results in a dictionary keyed by email, so each later row overwrites the earlier one. In the Claude Code Analytics API (part of the Admin API), a record covers one combination of dimension values, such as `terminal_type` and `is_remote`. Someone who worked in both `vscode` and `tmux` gets separate records for the same day. Daily totals come from summing an actor's records, where an actor is the user or API key that did the work. In Python, with `response` as the parsed JSON:

```python
totals = {}
for record in response["data"]:
    actor = record["actor"]
    name = actor.get("email_address") or actor.get("api_key_name")
    totals[name] = totals.get(name, 0) + record["core_metrics"]["num_sessions"]
```

The sum must span all pages of the day.